**Telling Anthropic which certificate authority to trust for a tunnel**

Ingrid runs infrastructure at a shipping company. She has an MCP tunnel in place, and she needs Anthropic to trust the company's own certificate authority (CA), which signed her gateway's server certificate.

The Claude Admin API handles this with Create Tunnel Certificate, which registers a public CA certificate for one tunnel:

```
POST /v1/organizations/tunnels/{tunnel_id}/certificates
```

She puts the tunnel's ID in the path, sends the PEM text as `ca_certificate_pem`, and includes the beta header `anthropic-beta: mcp-tunnels-2026-05-19`.

The endpoint is deprecated, though, and will be removed after a migration window. Ingrid's existing scripts keep working during that window with the `org:manage_tunnels` scope. Any new integration she writes should use `/v1/tunnels` on the Claude API, which supersedes this endpoint.